**Q: I want HTTP status and token counts per Claude Messages call in one query. Do I need to join different OpenTelemetry spans for that?**

No join is needed, because `anthropic.messages.create` has both groups. It carries the request span attributes, which describe the request itself, such as `anthropic.request.id`, `http.request.method` and `http.response.status_code` (absent when there was no response). It also carries the token usage attributes, such as `gen_ai.usage.input_tokens` and `gen_ai.usage.output_tokens`.

Both the Anthropic SDK and the Claude API emit this span. The SDK's version additionally has the attributes of every SDK span for a request. Token counts can differ between the two versions; for a failed or canceled request, the SDK's can be lower or absent.